Two empty-body POST requests decide whether a Claude Tag gateway passes at connection time. A token whose subject belongs to a different organization has to be refused with 401 or 403, and a token for a control agent inside the customer's own organization has to be accepted with a 2xx status. Both go to the gateway address entered in the console. The Claude Tag console calls this the connection check, while the gateway sample's code names it the registration test.